Filling in a config file for a chemistry lab's experiment-planning agent, a developer needs the exact model string. A colleague suggests asking for Claude Mythos 5.2 in case it's the stronger of the two new models.

The two have the same capabilities and differ in who can use them. Claude Fable 5.2, built for demanding reasoning and long-horizon agentic work, is open to all customers on the Claude API. Its ID is `claude-fable-5-2`. Claude Mythos 5.2 has the ID `claude-mythos-5-2` and is available to organizations verified through Anthropic's verification programs, such as the Cyber Verification Program.

A lab that hasn't been verified through one of those programs uses `claude-fable-5-2` and gives up no capability. These strings are the Claude API IDs, and the "all customers" availability applies to the Claude API. Availability on other platforms needs a separate check.